**What can I actually conclude when a query for Anthropic access events returns nothing?**

Something narrower than "nobody looked." With no `anthropic_access` events, your Compliance API Activity Feed shows no access by Anthropic personnel across the data that Access Transparency covers. Two caveats apply.

First, events can be late. One may arrive up to 2 business days after the access, so the most recent period isn't settled yet.

Second, on Claude Platform, data in customer-owned storage currently has no Access Transparency record at all, so an empty result is silent about it. If that storage is an Amazon S3 bucket, AWS CloudTrail in your own AWS account is where to see what's recorded about Anthropic's calls to the bucket.